Keeping response headers such as `set-cookie` from ever reaching the client is done, in the standalone proxy of Anthropic's Sandbox Runtime (srt), with `--strip-response-header <names...>`. A typical host strips `set-cookie` and `set-cookie2` while handing over its descriptors: 3 for the lifeline pipe, 4 for the listening socket, 5 for the socket to the decider (the process that rules on requests) and 6 for the CA pipe. The resulting `srt-proxy` command is:

```sh
srt-proxy --lifeline-fd 3 --listen-fd 4 --decider-fd 5 --ca-fd 6 \
  --strip-response-header set-cookie set-cookie2
```